**Q: I'd like to stage OIDC in Claude for Government while SAML keeps running, then cut over later. Possible?**

No, because only one protocol is active at a time. The **OIDC** and **SAML** tabs switch between two forms, and saving either one replaces the other. A saved single sign-on configuration takes effect immediately and applies to everyone, you included, so saving the OIDC form is the cutover.

Right after saving, select **Test sign-in**. It checks the connection with your own account while you stay signed in. If single sign-on fails, Primary Owners and tenant administrators can get in with the emailed sign-in link.